Halfway through an afternoon of refactoring a mobile game's save system, Tobias noticed a line pop up in his interactive Claude Code session about his helper model staying off, along with a remark about extra tokens:

```text
Advisor will not activate on the main model (advisor is less capable). Subagents may still use it and may use more tokens · /advisor
```

The helper is the advisor model, and this notification is how an interactive Claude Code session reports that the advisor ranks below the session's main model. It tells Tobias two things. The advisor is not attached to the main model's requests, although his selection is kept. Subagents whose model it can advise may still use it, and they may consume more tokens as a result. To get advice on the main model, he needs a higher-ranked advisor or a lower-ranked main model.